UKG Bryte, which brings UKG HR and workforce data into Claude, reads several kinds of time-off information. For an individual user it can read time-off balances, accrual history and the status of requests. For managers, it can also read team balances, team requests and time-off schedules. All of this is read through the user's own UKG sign-in and limited to what their UKG permissions allow.